**My agent has just one place to run commands, my own shell tool. I recently added web search to the Claude API request. Do I need to think about multiple execution environments if I never asked for a sandbox?**

Yes. Claude's web search and web fetch tools enable code execution automatically, so your application now has two execution environments: your client-side shell, and Anthropic's sandboxed container. Claude needs to tell the second apart from the first, and variables, files and state don't persist between them.

System prompt instructions are especially important in this setup. Tell Claude that the `code_execution` tool is for general-purpose computation in Anthropic's sandbox, that your shell tool is for the user's local system, files or data, and that results must be passed along explicitly in subsequent tool calls.